The refusal metric in an eval of a Claude API application is a separate measure that records the cases in which the model declined to answer. It exists because a refusal counts as a graded outcome and is not an error. Keeping it separate prevents two kinds of zero from being summed: refusal-zeros, where the model declined, and capability-zeros, where the model fell short on the task. A harness therefore neither files refusals with infrastructure failures nor folds them into the capability score.